**Cases that pass and fail with nothing changed**

Some eval cases switch outcome between two runs of identical code in an identical environment. If the margin required to retain an edit to a Claude-powered app is smaller than that churn, edits end up kept or reverted largely by chance, so the keep gate belongs outside this noise floor. Sizing the churn needs no separate experiment during hill-climbing, since re-running the app without the edit as a control already reveals it. The quantity measured is the same-environment flip rate.